**Q: Do all four user callbacks in the Zoom plugin's Linux Video SDK example take the same user helper as the first argument? I was going to copy one signature four times.**

They don't, so copying one signature would be wrong for two of them. In the `BotDelegate` class from the Zoom plugin's session-join example (anthropics/knowledge-work-plugins), the first parameter, a pointer to a helper interface, varies by event. `onUserJoin` and `onUserLeave` take an `IZoomVideoSDKUserHelper*`. `onUserVideoStatusChanged` takes an `IZoomVideoSDKVideoHelper*`, and `onUserAudioStatusChanged` takes an `IZoomVideoSDKAudioHelper*`. The second parameter is the shared one: every callback receives an `IVideoSDKVector<IZoomVideoSDKUser*>* userList`.

```cpp
virtual void onUserLeave(IZoomVideoSDKUserHelper* pUserHelper,
                        IVideoSDKVector<IZoomVideoSDKUser*>* userList) override;
virtual void onUserVideoStatusChanged(IZoomVideoSDKVideoHelper* pVideoHelper,
                                     IVideoSDKVector<IZoomVideoSDKUser*>* userList) override;
virtual void onUserAudioStatusChanged(IZoomVideoSDKAudioHelper* pAudioHelper,
                                     IVideoSDKVector<IZoomVideoSDKUser*>* userList) override;
```